**Nested loops in a plant-care app**

A gardening app diagnoses houseplant problems from user descriptions, calling the Claude API through Anthropic's TypeScript SDK. The developer wrapped each call in a hand-written loop of five attempts. When the service is busy, users wait far longer than five attempts should take.

Each pass of that loop already contains retries. The Anthropic SDKs automatically retry 429 and 5xx errors with exponential backoff, meaning the wait grows after each failure. The default is `max_retries=2`, so an error that reaches the app has normally been retried twice already, and the outer loop repeats the whole sequence.

Removing the home-made loop leaves the SDK to handle brief rate limits and server errors. One 429 needs separate handling: when the organization reaches its usage tier's monthly spend cap, retries fail until access resumes, however many are made.